**Design note: a repeatable `ant` CLI setup for Linux and WSL workstations**

*Goal.* Every developer should have the same release of `ant`, the terminal client for the Claude API, with working completion and a sign-in that their code can find.

*Version.* The setup script names a release from github.com/anthropics/anthropic-cli/releases by appending it to the curl installer, then verifies the install:

```bash
curl -fsSL https://platform.claude.com/install/ant.sh | sh -s 2.24.0
ant --version
```

This installer covers Linux and Windows Subsystem for Linux (WSL), so Windows developers install inside WSL with the same line.

*Sign-in.* Each developer runs `ant auth login` and completes the browser OAuth flow against the Claude Console. The credentials are kept locally, and the CLI draws on them when calling the API. For Windows developers we adopt one rule: having signed in within WSL, they run their code within WSL too, which lets it find the sign-in.

*Completion.* The CLI includes scripts for bash, zsh, fish and PowerShell. Our workstations use the first three, so the script runs whichever line matches the developer's shell:

```bash
# bash
ant @completion bash > /etc/bash_completion.d/ant
# zsh
ant @completion zsh > "${fpath[1]}/_ant"
# fish
ant @completion fish > ~/.config/fish/completions/ant.fish
```

The script ends by telling zsh users to restart their shell or run `autoload -U compinit && compinit`.